**Reading Claude for Government audit events oldest first, in larger pages**

Without extra parameters, the Claude for Government Compliance API returns at most 100 events per page, newest first. A collector that wants chronological order sends `order=asc` in place of the default `desc`, and one that wants a different page size sets `limit` anywhere from 1 to 5000. The chosen `order` belongs on every later request too, since the paging cursor `after_id` proceeds in that order while `before_id` reverses it.

```http
GET https://<claude-for-government-host>/gateway-api/v1/compliance/activities?order=asc&limit=5000
x-api-key: <your-compliance-api-key>
```